**Q: A colleague insists that every Linked billing app goes through Anthropic's review, both at launch and on every rename. Is that true for everyone?**

No. It depends on how your organization is billed. With invoiced billing, meaning that Anthropic invoices the organization for its Claude API usage, Anthropic doesn't review the organization's Linked billing app when it's published. Later edits are exempt too: no change to the live app starts a review, including a rename.

For other organizations, your colleague is closer to right. Publishing sends the app to review, and so does changing a live app's name, logo, homepage, or redirect URIs. Even there, changes to permissions or client authentication don't trigger one. Linked billing is a beta feature within Claude Platform OAuth.